A custom status line is the Claude Code feature for customizing what appears at the bottom of the interface. Once configured, it can show the current model, the working directory, the git branch, or other context. It is separate from the color theme, which is chosen with the `/theme` command or the theme picker in `/config`.